Beatriz uses Claude Code on Google Cloud and has a personal rule: pick one effort level at the start of a session and never touch it, for fear of losing the prompt cache. When a hard concurrency bug shows up mid-session, she hesitates to ask for deeper reasoning.

Claude Code 2.1.347 (December 14, 2026) improved both `/effort` and `ultrathink` on Bedrock, Google Cloud and the Claude apps gateway. With newer models, changing effort keeps the prompt cache, and `ultrathink` runs its turn at the xhigh effort level.

On a newer model, Beatriz can therefore change the level with `/effort` partway through and keep her cache. For a single difficult question, `ultrathink` gives that turn xhigh effort. The improvement was stated for newer models on those three platforms, so she should not assume it for older models.